**Q: Half our codebase uses plain `messages.create()` and half uses the raw-response variant. How does each half get the request ID?**

The Anthropic Python SDK has a route for each. A normal response object carries the ID as `_request_id`, a public property populated from the `request-id` header. A response obtained through `.with_raw_response` exposes the headers, so you read `request-id` directly:

```python
params = dict(
    model="claude-opus-5-6",
    max_tokens=1024,
    messages=[{"role": "user", "content": "Hello"}],
)

message = client.messages.create(**params)
print(message._request_id)

raw = client.messages.with_raw_response.create(**params)
print(raw.headers.get("request-id"))
```

There is no need to move the plain calls over to `.with_raw_response` just for the ID. The snippet makes two separate Claude API calls, and each line prints the request ID of its own call.